**`ant beta:worker poll`, with and without a script**

`ant beta:worker poll` is the CLI command that claims work for self-hosted Claude Managed Agents (beta). Run alone, it claims and executes sessions in a single process and carries each work item's secret, the per-session credential, to the worker for you. Add `--on-work` and the CLI calls your script once for each claimed item, which moves responsibility for the secret to that script:

```bash
ant beta:worker poll --on-work ./spawn.sh
```

The script gets the work item as JSON on standard input. It must extract the `secret` field and expose it as `ANTHROPIC_WORK_SECRET` in the environment of that session's sandbox and no other.